**A colleague swears she attested to three controls, yet my Compliance API Security posture pull has `"attestation": null` for all of them. Who's right?**

She may well be. The response omits several kinds of attestation, so `null` is no proof that nobody attested. It never shows:

- Failed (`control_failed`) attestations, on manual or automatic controls
- Completed attestations on automatic controls
- any attestation on an information-only control

An accepted risk on an automatic control is also `null` for as long as the check passes on the accepted value. To confirm what she did, look in the Activity Feed, which records the omitted kinds of attestation as well.